A biostatistician opens a protocol outline to add his part and sees a mix of slanted sentences, bracketed passages and pointed brackets. He cannot tell which words are directions to him and which are sample wording.

The file is the clinical trial protocol template from the clinical-trial-protocol skill in Anthropic's anthropics/healthcare repository, and its formatting works as a key. The template contains two types of text. Instruction/explanatory text appears in *italics* and provides information on the content that should be included. Example text is indicated in [regular font] and is there to aid protocol writing.

Within example text, `<angle brackets>` mark a place where specific information must be inserted. The biostatistician reads the italics as directions that will be deleted, treats the regular-font passages as samples to keep, modify or delete, and supplies his trial's details wherever angle brackets appear.